Jackie Bow of Anthropic's Detection Platform Engineering team recounted what happened when the CLUE (Claude Looks Up Evidence) team let Claude explore during security investigations. "When we gave Claude latitude to explore—access to tools and a goal, rather than a rigid sequence—it often took investigation paths we wouldn't have prescribed. Sometimes those paths surfaced context we'd have missed," she said. Anthropic's article attributes CLUE's reported false-positive and time-savings results to Claude Sonnet and Opus models.